`CLAUDE_CODE_MAX_CONTEXT_TOKENS` is added through Claude Code managed settings, and that route carries a risk for Claude Desktop deployments on an LLM gateway: new managed settings can replace Claude Desktop's policy, including the sandbox. For this reason, an administrator declaring a context window for unrecognized model IDs should follow the documented procedure "Add a key to Claude Code managed settings" when putting the variable in the `env` block on each device.